**Q: I think a CAISey thread in the Claude for Financial Advisors plugin can run to three calls if CAISey stops to ask which household is meant. Is that correct?**

That is correct. Under the rules in `ask-caisey.md`, part of Anthropic's Claude for Financial Advisors plugin, a read of CAIS gets one follow-up in its thread. When CAISey, CAIS's assistant, lists matching households and asks which one is meant, Claude's reply naming the household does not count as that follow-up. Once CAISey has answered, Claude may still ask once more for the fields CAISey left unstated. Such a thread can therefore take three calls: the question, the reply and the follow-up.